**Option objects, instances and shadows in `pptxgenjs`**

`pptxgenjs` mutates option objects in place, converting their values to EMU on first use, according to Anthropic's `pptx` skill (anthropics/skills on GitHub). A `shadow` or options object must therefore never be shared across two `add*` calls; build a fresh one each time. Each output file also needs its own `new pptxgen()` instance, which is never reused. Shadow `offset` must be ≥ 0, since a negative value corrupts the file. A shadow is cast upward with a positive offset and this angle:

```js
angle: 270
```